**One `ClaudeAgentOptions` shape behind two interfaces**

The guided demo and the breakouts in Anthropic's agent-sdk-workshop repository look different to configure, since one uses booleans and the other uses lists. Underneath, they arrive at the same `ClaudeAgentOptions` shape, the structure that carries the agent's SDK options. You can confirm this by comparing the two Python functions that share the pattern: `_build_options()` in `02-breakouts/_shared/agent_base.py` and `build_options()` in `01-guided-demo/agent.py`.